The runtime forecast for a film-subtitling pipeline keeps coming out about three times too high. The pipeline runs three agent threads side by side, one per language, and the developer feeds the forecast from the first duration field that turned up in the session object.

A Claude Managed Agents (beta) session has two fields named `active_seconds`, and they measure different things. The one in the `stats` object sums each thread's own active time. The one in the `usage` object is the time during which at least one thread was running, with overlap counted once. If three threads work through the same 100 seconds, `stats.active_seconds` adds up to 300, while `usage.active_seconds` shows 100.

Runtime cost is priced on `usage.active_seconds`, so the forecast should read that field. Keep `stats.active_seconds` for questions about the combined working time of all threads.